Each month a risk program manager presents a visual summary of the company's devices and vulnerabilities to department heads. He wants to see which summary screens already exist, adjust one, and assemble a new one by describing it in ordinary words.

His data is in JupiterOne, which maps cloud resources, identities, devices, vulnerabilities and their relationships into a queryable graph. Building dashboards is one of the listed abilities of the JupiterOne connector for Claude, and five tools concern dashboards:

```
create-dashboard
create-dashboard-widget
update-dashboard
get-dashboards
get-dashboard-details
```

Two names begin with `get`, one for dashboards in the plural and one for a dashboard's details. Two begin with `create`, one for a dashboard and one for a dashboard widget. The fifth, `update-dashboard`, matches his plan to adjust an existing one. All five run with his existing JupiterOne user permissions.